Anthropic's Preserved thinking page documents which Claude models run the preserved thinking check and what a failed check does on each of them. It matters in Claude API cost work because some savings come from editing conversation history, `system` or `tools`, or from switching models, and those changes can be affected by the check. The page governs which history edits are valid. An auditor fetches it once such a change enters the shortlist of cost levers, and before proposing the code diff for that change.